Ahead of a morning meeting, an analyst has a handwritten note with four companies on it, each recorded differently. One is a plain name, one a web address, one a link to a LinkedIn page, and one just a stock symbol. He needs basic facts on each: how big it is, where it is based, and what business it is in.

All four entries work with `enrich-company`, part of the RocketReach plugin for Claude Code and Cowork. It looks up a company profile by name, domain, LinkedIn URL or ticker symbol, so the analyst can use whichever identifier he has. According to the plugin's Claude marketplace listing, the result is a complete company profile that includes domain, employee size, location, revenue, industry and other firmographic data, meaning descriptive facts about the firm.